**Case comparison: the same attestation in three organizations**

Three organizations each attest to a security control on the Security posture page in claude.ai. An attestation records how the organization stands on the control, as Completed, Accepted risk, or Failed, and all three choose Accepted risk. That value belongs to the attestation's *fields*. A written answer saved with it is the *comment*.

**Organization A has zero data retention (ZDR) for Claude Code.** Its administrator writes an answer and saves. Anthropic stores the fields and the comment alike, since ZDR for Claude Code gives attestations no exemption.

**Organization B has customer-managed encryption keys (CMEK).** If its key is already in effect, the comment is stored encrypted with that key, while the fields are stored and not encrypted with it. Timing can change the result. Suppose B set up its key that morning. A key might not take effect as soon as it is set up, and a comment saved before it does stays under Anthropic's key.

**Organization C is on a HIPAA-ready Enterprise plan.** The fields are stored, but a comment usually cannot be saved. Any comment that was saved is stored. If C has a setting that blocks comments, adding CMEK or ZDR for Claude Code would not lift it.

**Common to all three.** None of these settings shortens the time for which Anthropic stores the fields or a saved comment.